**Q: I'd rather not use the demo launcher script. Can I start the commerce-agents telecom API and web apps separately?**

A: You can. The telecom example (ACME Mobile) in Anthropic's anthropics/commerce-agents repository can be started piece by piece, as long as you first run `npm ci` in `examples/`. After that, start the API with uvicorn and each web app with `npm run dev`:

```bash
uvicorn telecom.api.main:app --app-dir examples --reload --port 8002
(cd examples/telecom/storefront-web && npm run dev)     # :3002
(cd examples/telecom/merchant-web && npm run dev)       # :3102
```

The API listens on port 8002. The storefront in `examples/telecom/storefront-web` comes up on port 3002, and the merchant portal in `examples/telecom/merchant-web` comes up on port 3102.